When Claude writes a file while running code in one Claude API request and a follow-up request needs that file, the work can continue in the same environment. The follow-up request passes along the `container.id` value taken from the earlier response. The time frame to plan around is 30 days, which is how long containers of the code execution tool persist.